**I archived a Claude project last month and now I need something from one of its chats. Where did it go, and are the conversations lost?**

Nothing is lost. Conversations from archived Claude projects can still be accessed, so the chat you need remains available.

There are two places to look. Archived projects appear at the bottom of your main projects list, and you can also open them from the archived projects tab on the Projects page at claude.ai/projects. If you decide to work in the project again, click the three dots ("...") in the upper right corner of the project in that tab and select "Unarchive" to make it active.